The readiness verdicts from the code-modernization plugin's modernize-preflight command set different requirements per command. `assess`, `map` and `extract-rules` need Checks 1–2 (stack detection and analysis tooling) mostly green and few missing includes. `brief` needs no tooling, only the discovery artifacts, plus `DELTA_CATALOG.md` for a same-stack uplift. `harden` needs Check 2 and any stack-specific SAST tooling found. `transform` and `reimagine` also need Check 3 (build toolchain) green for the target stack; a red legacy toolchain is Ready-with-gaps, since equivalence falls back to recorded traces instead of dual execution.